"The 4D Framework" is a lesson in Claude Academy's AI Fluency for Creative Work course with three learning goals. By the end, learners can describe the four AI Fluency competencies (Delegation, Description, Discernment, and Diligence), recognize the Two Nested Loops and how both loops work in action, and understand how the course uses those loops. Its video runs 12 minutes, examines each competency, and demonstrates how the four form the loops.